**Q: If I send one header when updating a Claude telemetry destination, does it overwrite the whole set? I only want to rotate a token.**

It doesn't overwrite the set. The Claude API's beta Update a Telemetry Destination endpoint (`POST /v1/organizations/telemetry_destinations/{destination_id}`) merges the `headers` map into the destination's delivery headers by name, comparing names case-insensitively. A string value sets or replaces that header, a `null` value removes it, and omitted headers don't change.

A request that sets a header value must also include `endpoint_url`, and the current URL is accepted:

```json
{
  "endpoint_url": "https://otel.example.com",
  "headers": {"x-collector-token": "rotated-token", "x-old-tag": null}
}
```

If the destination has four or more other headers, send their values again in the same request. A hostname or port change removes all stored headers first.